**Why similar content gets different verdicts in different places**

Swearing can earn a block under a news article and only a flag in a forum thread. A wine ad that meets the policy can be approved, while a wine ad placed in email is blocked. The difference comes from where the content appears: each compiled rule may carry a scope, and it is skipped as out of scope when that scope doesn't match. These context-scoped rules are part of the moderation pipeline in the Claude Cookbook's "Content policy enforcement with Claude", where the examples use fictional policies that illustrate the pattern only.